**How the Common Room watchlist skill identifies champion moves**

The watchlist skill belongs to the partner-built Common Room plugin in the GitHub repository anthropics/knowledge-work-plugins. One of its jobs is to tell a seller when a champion, such as a contact tagged "Champion" in the workspace, has changed companies.

The evidence comes from a contact query on `memberJobChangedAt`. In its results, `previousCompany` names the old employer and `currentCompany` names the new one. For each move the skill keeps the person's name, the previous company, the new company and its domain, the new title, and `jobChangeDate`. Claude is told never to infer a move from a title alone.

The date needs careful reading. `jobChangeDate` holds the month in which the new role started, not the moment the move was detected. Detection often comes weeks or months later, and for that reason the query looks back 90 days. The reporting rule matches this: every move is written as "role started [Month YYYY]", the list runs newest first, and no move is called new or recent. A scheduled task's prompt can list the moves already reported so that later runs skip them.

Once a move is found, the skill examines the new company, and the method depends on whether Common Room already holds it. If it does, the skill checks the owner, the segments, the customer status and any open opportunity. If it does not, the skill finds the company in Common Room's Prospector data by querying `ProspectorCompany` with `groupWebsite` `eq` the domain taken from `currentCompany`. That lookup requests `description`, `employees`, `revenueRange`, `subIndustry`, `technologies` and `location`.